A health journalist profiling startups asks each one what it is ultimately trying to fix beyond its daily features. For Juno, an AI health assistant that runs its voice and text agents on Claude, the larger goal is diagnosis. Co-founder and CEO Marshall Gould explained the reasoning in Anthropic's customer case study: "The one thing every person with a chronic illness has in common is that they were once undiagnosed." Juno's everyday work is turning conversations about how users feel, together with the medical history and biometrics they bring in, into symptom patterns and doctor-ready summaries. The company wants to compress the path to diagnosis by structuring a long history, lab results and daily conversation into something a doctor can read in a page. Gould and his co-founder both live with chronic conditions.